**Q: We're building an internal Rust service that sets up an Anthropic workspace for each team. Which SDK methods create, fetch, change and list workspaces, and what comes back?**

In the Anthropic Rust SDK, these methods are on the beta resource `client.beta().organization().workspaces()`. A new workspace comes from `create(WorkspaceCreateParams)`, which sends `POST /v1/organizations/workspaces`. An existing one is addressed at `/v1/organizations/workspaces/{workspace_id}`, where `retrieve(WorkspaceRetrieveParams)` uses GET and `update(WorkspaceUpdateParams)` uses POST. You get a `BetaWorkspace` from all three. Listing is done with `list(WorkspaceListParams)`, which sends `GET /v1/organizations/workspaces` and returns `Page<BetaWorkspace>`.

```rust
// params: WorkspaceCreateParams -> BetaWorkspace
client.beta().organization().workspaces().create(params).await
```